**Mid-session in Claude Managed Agents, can I swap MCP servers and attach a vault for just that session, leaving the shared agent alone?**

You can do the first but not the second. In Claude Managed Agents (beta), `sessions.update()` changes `tools` or `mcp_servers` on one running session without touching the agent object, the persisted config that your sessions reference. Swapping MCP servers on a live session is covered by that call, and so is changing its tools.

Vaults are the limit. `vault_ids` attaches only when the session is created, so `sessions.update()` cannot add a vault to a session that is already running. Decide which vaults a session needs before you start it, and supply `vault_ids` when you call `sessions.create()`.